**Our append-only refactor is merged. I'd like to flip it on for all Claude sessions at once, since it strictly reduces history edits. Any reason to stage it?**

There is one. Preserved thinking on the Claude API depends on the content before each `thinking` block staying as it was sent, and the refactor can itself be a change for conversations already running if it alters what goes into `system` or `tools`.

Handle it like any other release touching those fields. New conversations get the new versions; a running conversation keeps the `system` and `tools` from its last successful request. The exceptions still apply to running conversations: a tool removed or an instruction changed for safety, and the deletion of secrets, injected text or personal data that you must remove.